`answer_query_level_two(query, db)` produces the Level 2 answer in the Claude Cookbook retrieval augmented generation (RAG) guide published July 2, 2024. It builds a prompt from the query and retrieved context, then sends it through the `anthropic` Python library as a single user message to `claude-haiku-5-5`, with `max_tokens` set to 2500. As written, the context comes from `retrieve_base(query, db)`, not from `retrieve_level_two`.

```python
documents, context = retrieve_base(query, db)
# prompt is built from query and context
response = client.messages.create(
    model="claude-haiku-5-5",
    max_tokens=2500,
    messages=[{"role": "user", "content": prompt}],
)
```